Nobody on the team behind a spreadsheet-formula assistant ever configured how hard the model should reason. They call the Claude API, and they now plan to replace Claude Opus 4.7 with Claude Opus 5.6 by editing only the model name.

That edit also changes thinking behavior. Both models use adaptive thinking, where the model decides how much to think and the effort parameter steers it. They differ in two ways. On Claude Opus 5.6 adaptive thinking is always on, whereas Claude Opus 4.7 is listed simply as adaptive. The Claude API default for effort is also lower: `high` on Claude Opus 4.7, `medium` on Claude Opus 5.6.

Because the assistant relies on defaults, its requests would go from `high` to `medium` after the swap. The team should choose an effort value deliberately when migrating.